**Nine, seven, four, three: how preserved thinking narrows across Claude's platforms**

Preserved thinking determines which thinking blocks from earlier turns a Claude model can use when your code sends them back. Its availability in the Messages API is easiest to remember as a series of shrinking sets.

The full set has nine members: Claude Fable 5.2, Claude Mythos 5.2, Claude Fable 5.1, Claude Mythos 5.1, Claude Opus 5.6, Claude Opus 5.5, Claude Sonnet 5.6, Claude Sonnet 5.5, and Claude Haiku 5.5. The Claude API offers the feature for all of them, in Managed Agents as well as the Messages API. Amazon Bedrock (bedrock-runtime) and Microsoft Foundry (hosted on Anthropic) cover the same nine, for the Messages API.

Take away the two Claude Mythos models and seven remain. That is the set on Claude Platform on AWS, where the Messages API and Managed Agents match.

Two platforms stop at four models, and their sets are not the same:

| Platform (Messages API) | Shared models | Fourth model |
| --- | --- | --- |
| Amazon Bedrock | Claude Opus 5.5, Claude Sonnet 5.5, Claude Haiku 5.5 | Claude Fable 5.1 |
| Microsoft Foundry (hosted on Azure) | Claude Opus 5.5, Claude Sonnet 5.5, Claude Haiku 5.5 | Claude Sonnet 5.6 |

The Azure hosting therefore has no Claude Fable model, no Claude Mythos model, and no Claude Opus 5.6. Neither Bedrock offering lists the feature for Managed Agents.

The overlap of those two sets is the smallest group. Claude Opus 5.5, Claude Sonnet 5.5, and Claude Haiku 5.5 have preserved thinking in the Messages API on every platform named here, and on both Claude Models on Google Cloud offerings too.